**Decision guide: can this application use server-side fallback, and with what price exposure?**

Server-side fallback lets the Claude API take a refused request, try another model and return one response. Four questions settle whether it fits and how predictable its cost will be.

**Is beta acceptable on your platform?** The feature has beta status and needs the header `server-side-fallback-2026-07-01`. It is offered on the Claude API and on Claude Models on Google Cloud (Anthropic managed).

**Is your model supported?** Ten models are:

| Family | Model IDs |
| --- | --- |
| Fable | `claude-fable-5-2`, `claude-fable-5-1`, `claude-fable-5` |
| Mythos | `claude-mythos-5-2`, `claude-mythos-5-1` |
| Opus | `claude-opus-5-6`, `claude-opus-5-5`, `claude-opus-5` |
| Sonnet | `claude-sonnet-5-6`, `claude-sonnet-5-5` |

**Do you need to know the possible prices ahead of time?** If so, put a list of named models in the `fallbacks` field. The feature itself is free of extra charge and each attempt uses its own model's prices, so the models you name tell you which rates can appear. Accept that the list is then yours to keep up to date.

**Do you need to restrain an individual attempt?** Two kinds of per-entry setting help. To limit how much a fallback model writes, put `max_tokens` or `output_config.effort` on its entry. To avoid Fast mode pricing, which governs any attempt that runs in fast mode, set that entry's `speed` to `null`, and the attempt runs at standard speed and prices.

An application that must forecast costs closely would combine these: a named list, an output limit on each entry, and `speed` set to `null` wherever fast mode is not wanted.